After refreshing his sandbox's read access to his Windows profile, a freelance web developer named Callum sees in the output that a folder his earlier sessions could write to has been dropped. He wants to know why.

Anthropic Sandbox Runtime (srt) on Windows (alpha) can keep write grants on project roots from earlier sessions. When the profile read grant runs, it forgets any kept write root that is an exclusion, lies inside one, or lies above one. An exclusion is a path left out of the grant, such as a credential store. The reason is inheritance: the root's inheriting allow would otherwise reach the excluded store. Each forgotten root is named in the command's output and in the result under `forgottenRoots`. Asking for the root again will not restore it, because a session that asks for such a root is refused anyway.